`com.anthropic:anthropic-java-aws` is the Java artifact that adds Claude Platform on AWS support to the Anthropic Java SDK. It is declared beside `anthropic-java`, and the two must be at the same version. It supplies `AwsBackend`, which is handed to the `AnthropicOkHttpClient` builder as the backend.

```java
import com.anthropic.aws.backends.AwsBackend;
```

```java
AnthropicOkHttpClient.builder().backend(AwsBackend.fromEnv()).build()
```